# Questions admins ask about Claude Code mods

A mod is a plugin that runs code inside Claude Code. These answers assume that you deploy managed settings.

**Can our mod live in a GitHub repository and still count as ours?**
Yes, on Claude Code v2.1.324 or later. For a remote marketplace, managed settings must declare it in `extraKnownMarketplaces`, set the plugin to `true` in `enabledPlugins`, and put the mod's id, such as `acme-guard@acme-tools`, in either `appendPlugins` or `prependPlugins`. A `prependPlugins` list also needs `sec-default@builtin` to retain the built-in guard, which is Claude Code's own policy mod. Pinning both the marketplace and the mod's entry gives you control over when its code changes.

**Is `enabledPlugins` enough by itself?**
No. A plugin enabled there can still be classed as a user's, as happens to a directory plugin that misses a condition. Both ordering lists then skip it and it runs among users' mods. `allowManagedModsOnly` refuses it, and `allowManagedHooksOnly` stops it from loading. The user's debug log explains why, on a line that opens with the plugin's id followed by `is enabled by managed settings, but`.

**What does a user see when sideloading is blocked?**
With `"disableSideloadFlags": true` in managed settings, this command exits:

```bash
claude --plugin-dir ./any-mod
```

Its message starts `--plugin-dir is disabled by your organization's managed settings (disableSideloadFlags)`.

**Do users' mods slip through if the guard hits an error?**
The guard fails closed. When it is unable to read managed settings, every user's mod is refused at load. When a user's mod has approved a call and the guard is unable to check the deny rules for it, that call is refused.